**Design note: modelling `tool_changes` entries in a client**

*Context.* Our client parses responses from the beta Messages API (`POST /v1/messages`). Under the compact-2026-09-04 beta, a `compaction` block (a summary replacing the messages it covers) may include `tool_changes`, a list of `tool_addition` and `tool_removal` entries that take the request's `tools` to the tool set in effect when the summarized messages end.

*Decision 1: removals and additions get separate types.* A `tool_removal` entry states that the compacted range withdrew a tool from the request's `tools`, an MCP tool or an MCP toolset. Its `tool` field only ever points at something, in one of three forms: `tool_reference`, `mcp_tool_reference` or `mcp_toolset_reference`. A `tool_addition` accepts those three forms and a fourth, `tool_definition`, which carries the definition by value.

*Decision 2: the definition is a wide union.* The `definition` inside a `tool_definition` is a `BetaResponseToolUnion`. Besides a custom tool, it may be a definition for bash, code execution, the browser toolset, computer use, the computer toolset, memory, the text editor, web search, web fetch, the advisor tool, tool search (BM25 or regex), an MCP toolset or the wait tool. One member is `BetaToolBash20241022`, identified by `type: "bash_20241022"` and `name: "bash"`, whose optional fields are `allowed_callers`, `cache_control`, `defer_loading`, `input_examples` and `strict`. A definition reported inside `tool_changes` comes without `cache_control`.

```json
{
  "type": "tool_addition",
  "tool": {
    "type": "tool_definition",
    "definition": {"type": "bash_20241022", "name": "bash"}
  }
}
```

*Decision 3: store the original JSON.* Both entry kinds must be sent back unchanged, so the client keeps the received entry and resends that, using parsed copies only for display.